**Q: I came across a "launch-review" skill in Anthropic's claude-for-legal repository. What does it actually do?**

It belongs to the product-legal plugin in the claude-for-legal GitHub repository, and it runs a full legal review of a product launch. The skill has Claude read the PRD (the product requirements document), check every category in the team's own review framework, and calibrate each finding against what actually blocks a launch at that company. The output is a category-by-category review memo in the team's house format. The skill states its goal this way: "a PM reads it and knows exactly what has to happen before they ship." As with every output of the plugin, the memo is a draft for attorney review and not a legal conclusion.